**Can I just put a wildcard in the `skills` list to enable everything in the Agent SDK?**

No. The `skills` list in the Claude Agent SDK accepts exact skill names and nothing else. When an entry can't work as an exact name, `query()` rejects the list before the session even starts. To let Claude invoke every skill the SDK discovered, pass the string `"all"` as the option's value in place of a list.

TypeScript:

```typescript
const options = { skills: "all" };
```

Python:

```python
options = ClaudeAgentOptions(skills="all")
```

Keep the list form for cases where you want to name specific skills, and pass `[]` if Claude should invoke none.